**What the SDK auto-resume helper does for Resumable Messages**

The auto-resume helper in the Anthropic SDKs (`BetaAutoResumeMiddleware` in Python) acts on requests made through `client.beta.messages`. The equivalent path is `client.Beta.Messages` in C# and Go, `client.beta().messages()` in Java and Rust, and `$client->beta->messages` in PHP. For those requests, the SDK enables the Resumable Messages beta, which continues paused Claude turns, sends the beta header, and returns the output of all the requests as one response. Its stream doesn't repeat output from before a pause.